On Claude Models on Google Cloud (Anthropic managed), data residency comes with two limits. First, the Messages API is the sole API listed for it. Second, workspace-level geography is fixed: the workspace geo, which governs where data is stored at rest and where endpoint processing occurs, cannot be configured, and neither can the workspace's inference geo settings, which govern where model inference runs. Every workspace on this platform uses `"us"` as its workspace geo.